Claude Approvals is what connects a Code Review result to approval requirements on a GitHub pull request. Code Review is the managed service in which Claude reviews pull requests, and a review alone neither approves nor blocks anything. When a repository contains a Claude Approvals policy file, the policy can use the review's result to decide who has to approve. The same policy can also change which pull requests receive an automatic review.